A team lead has just taken over the payments service and wants its Grafana alarms delivered to her own team. Many other teams share the same instance, and she does not want to disturb their setup. What she needs to change is the notification routing tree, which Grafana exposes through the provisioning API:

```
GET /api/v1/provisioning/policies
PUT /api/v1/provisioning/policies
```

The grafana-api skill's reference (grafana plugin, `anthropics/claude-tag-plugins`) attaches a warning to this endpoint: PUT replaces the whole tree, so GET first. A PUT containing only her payments route would become the entire tree. The safe order is to fetch the current tree with GET, make her change in that copy, and send the complete tree back with PUT. Adding `X-Disable-Provenance: true` to the PUT lets people edit the result in the Grafana UI.